**"Replace the CA of your server certificate" for Claude Enterprise MCP tunnels**

"Replace the CA of your server certificate" is one of three procedures for moving a running Claude Enterprise MCP tunnel to a new certificate authority (CA). It is the one to use if you supplied a server certificate when you deployed. Preparation for the replacement comes first. That preparation includes a terminal with OpenSSL 3 and access to each install, an Owner (Owner or Primary Owner), and room for one more CA under the tunnel's limit of two CAs.